With a documentation-site generator, a technical writer spends twenty minutes agreeing on an outline with Claude Fable 5.2, then leaves while it writes the whole manual from the codebase. The developer wants quick replies in the first part and deeper work in the second, without losing the prompt cache built up during the discussion.

A single workflow can mix `effort` levels, which set how much the model thinks. Plan and iterate at `medium`, then raise effort for the long, unattended part; `high` suits such runs.

Per-message effort changes the level within a conversation and keeps the prompt cache. It is a beta feature, enabled with this header:

```text
mid-conversation-output-config-2026-07-01
```

It isn't available on every platform, so check the platform list first. Without it, a new top-level `effort` value on the next request changes the level but can invalidate the cached messages.